With Claude Platform on AWS, eight models support per-message effort in the Messages API: Claude Fable 5.2, Claude Fable 5.1, Claude Opus 5.6, Claude Opus 5.5, Claude Opus 5, Claude Sonnet 5.6, Claude Sonnet 5.5 and Claude Haiku 5.5. The feature, which is in beta, sets a new effort level for later turns through a `system` message. Neither Claude Mythos 5.2 nor Claude Mythos 5.1 is on this platform's supported list.